`claude_proj_` and `chan_` are the ID prefixes of the two kinds of claude.ai project. The first marks a classic project, which bundles chats. The second marks a project in the new projects experience, one ongoing conversation in which Claude coordinates related work. The Admin API project tag endpoints, in beta for eligible Claude Enterprise organizations, accept both when reading or setting labels such as `cost_code`. Exceptions exist: a project protected with trusted devices, for example, returns a `404` error.